**`connectToServer` and the server launch command in Kotlin**

`suspend fun connectToServer(serverScriptPath: String)` connects the Kotlin client in the Model Context Protocol (MCP) "Build an MCP client" tutorial to a server, and it begins by picking a launch command from the file extension. A `.js` file runs with `node`. A `.py` file runs with `python` on Windows and `python3` elsewhere. A `.jar` file runs with `java -jar`. Every other extension throws an `IllegalArgumentException`.

```kotlin
val command = buildList {
    when (serverScriptPath.substringAfterLast(".")) {
        "js" -> add("node")
        "py" -> add(if (System.getProperty("os.name").lowercase().contains("win")) "python" else "python3")
        "jar" -> addAll(listOf("java", "-jar"))
        else -> throw IllegalArgumentException("Server script must be a .js, .py or .jar file")
    }
    add(serverScriptPath)
}
```